Before an Owner on a Team or Enterprise plan sets a monthly spend limit, adds Claude to channels, and launches Claude Tag, the Slack workspace has to be linked to the Claude organization. Linking is done with a pairing code, which the Owner types into the setup page at `claude.ai/admin-settings/claude-tag`. The code comes from Slack itself, in response to sending the message `@Claude connect`. Only an Owner can carry out this setup.